**Q: When Claude customizes a Cowork plugin for my company, will it ask me to approve every single change?**

No. The cowork-plugin-customizer skill, in Anthropic's knowledge-work-plugins GitHub repository, handles this in Phase 3 (Complete Todo Items). If your own free-form input from Phase 0 gave a clear answer, or the knowledge MCPs searched in Phase 1 did (your company's chat, document and email sources), Claude is told to apply the change directly, without confirmation. For any item that neither source settled, the skill tells Claude to ask you with the AskUserQuestion tool. It specifically warns Claude not to assume that "industry standard" defaults are correct, so a missing answer leads to a question and not to a guess.